The Model Context Protocol (MCP) consists of two layers. The data layer defines the JSON-RPC based protocol for client-server communication and is conceptually the inner layer. The transport layer defines the communication mechanisms and channels that enable data exchange between clients and servers, and it is conceptually the outer layer.